**We've always called `client.beta.user_profiles` in the Anthropic Python SDK. I never set a beta header, so why are the enforcement fields missing?**

Some releases of the beta namespace add a user profiles beta to the `anthropic-beta` header on their own. The `user-profiles-2026-09-04` beta and earlier ones omit `enforcement_status` and `enforcement_actions`, the fields that show restrictions and bans. Switch to the non-beta namespace:

| SDK or tool | Use | In place of |
| --- | --- | --- |
| Python | `client.user_profiles` | `client.beta.user_profiles` |
| TypeScript | `client.userProfiles` | `client.beta.userProfiles` |
| C#, Go | `client.UserProfiles` | `client.Beta.UserProfiles` |
| Java | `client.userProfiles()` | `client.beta().userProfiles()` |
| PHP | `$client->userProfiles` | `$client->beta->userProfiles` |
| Rust | `client.user_profiles()` | `client.beta().user_profiles()` |
| CLI | `ant user-profiles` | `ant beta:user-profiles` |